**Not auto-joined** is a label on a row in Claude Tag's **Auto-join channels** table. It marks a Slack channel name pattern that the auto-join list no longer carries but that still has bundles attached. Claude joins no new channels for that pattern. Its bundles, however, keep attaching in matching channels Claude is already in. Remove the bundles from the row to end that.